Locating suspect parts for a containment plan calls for on-hand quantities broken out by part and by location. That data sits on the `inventory` tab, which is consulted ahead of the ERP. The absence of the tab must never be recorded as zero stock on hand. Both instructions are given to Claude by the `ncr-writeup` skill in Anthropic's Claude for Manufacturing plugin.